Devon coordinates research at a food manufacturer. One Claude project carries several labels, including a region, an owner and a product line, and only the owner has changed. He does not want to disturb labels that other people set.

Those labels are the project's tags, each a key with a value. The Claude API's beta Organization endpoints read and write them on one path:

```
GET  /v1/organizations/apps/projects/{claude_project_id}/tags
POST /v1/organizations/apps/projects/{claude_project_id}/tags
```

`GET` retrieves the project's tags. `POST` sets or removes tags by merging the changes into the tags the project already has, and values for keys that the request doesn't name are kept. Devon names only the owner key, and the region and product line remain. To remove a key's value, he sends `null` for it, which a project's tags accept for that purpose.